**I assumed Claude Code on a Mac always keeps my login in the Keychain, but I found `~/.claude/.credentials.json` after SSHing in. Why does that file exist?**

On macOS, Claude Code saves credentials to the login Keychain, but it has a fallback. When the Keychain rejects the write, Claude Code stores your login in the plaintext `~/.claude/.credentials.json` file instead. A rejection can happen when the Keychain is locked in an SSH session, or when its password is out of sync with your account password.

The fallback doesn't cover everything. A Console login that creates an API key fails until the Keychain is writable again. To see whether that's your situation, run `claude doctor` and look for a warning starting with `macOS Keychain is not writable`.